**Are there failures I should keep away from Claude's `redirect_uri` entirely?**

*Threat-modeling our connector sign-up with Claude. Which outcomes must never bounce back to the client?*

There are two, in this beta flow where your authorization server holds Claude's request while it signs the person in through `auth.claude.com`.

1. **A callback you can't trust.** If the returned `state` matches neither a saved Claude request nor a flow that your product started, or `iss` is missing or wrong, redirect to an error page on your own site.
2. **An expired request.** If you saved Claude's request more than 30 minutes before the redirect, don't redirect. Claude refuses it, so ask the person to connect again from Claude.

Redirects with `error=access_denied` or `error=server_error` do go to Claude's `redirect_uri`, with Claude's `state`.